**On our cloud platform, some refusals arrive without `fallback_has_prefill_claim` at all. Should I treat that as "don't continue"?**

No, treat it as "try continuing." In fallback credit (a Claude Platform beta, header `fallback-credit-2026-07-01`), a continuation retry sends the refused response's partial content, along with the credit token, to another model. Some cloud platforms can leave `stop_details.fallback_has_prefill_claim` out, so only an explicit `false` rules the continuation out. In the Python SDK:

```python
details = response.stop_details
try_continuation = details.fallback_has_prefill_claim is not False
```

The `is not False` comparison passes for both a true flag and an absent one. If the continuation is then rejected with a 400 error, resend the original request with the token.